Customer-owned storage is the bucket in your own cloud account that Enterprise Frontier Safeguards (EFS, in beta) requires. Which provider can host it depends on where you use Claude:

- **Claude Platform:** Amazon S3 or Google Cloud Storage.
- **Claude Platform on AWS:** Amazon S3.
- **Claude Models on Google Cloud (Anthropic managed):** Google Cloud Storage.

Of these three, only Claude Platform offers a choice between the two providers.